Computer use support in the Claude 4 generation covers six models. Four are Opus models: `claude-opus-4-8`, `claude-opus-4-7`, `claude-opus-4-6` and `claude-opus-4-5-20251101`. The other two are `claude-sonnet-4-6` and `claude-haiku-4-5-20251001`. The computer use tool gives these models screenshot, mouse and keyboard control of a desktop, but the tool version that each one accepts differs, so confirm the version before sending a request.